"Reading [skill's name]" is the line in Claude's thinking that shows a Claude Skill was loaded for a request. Its absence means the task, as described, did not match the skill's name or description. The user can adjust one of them, or mention the skill by name, and then try again.